The ordinary file tools are how an agent in Claude Managed Agents reads and saves cross-session notes. The notes appear inside the container as a mounted directory, which the agent handles as files. How does the agent learn that the directory is there? A system-prompt note tells it. All of this follows from one step by the developer: listing a memory store, the public beta collection of persistent text documents, in the session's `resources[]`.